**Escalating from Claude Sonnet 5.5 to Claude Opus 5.5, each with its own tool set. Which request fails, and whose block is blamed?**

In an observation on the Claude API on 2026-12-16, with each model given its own fixed prompt or tool set and `prefix_mismatch_behavior` in `"error"` mode, Sonnet 5.5 to Opus 5.5 returned a 400 on the switch itself. The route Opus 5.5 to Sonnet 5.5 and back returned a 400 on the return. Both times the failing thinking block was Sonnet 5.5's. In `"drop_block"` mode, only the other model's blocks are dropped. The cause is the prefix check, which requires the conversation before a block to be unchanged, so send both models the same `system` and `tools`.